**Q: All the Anthropic SDKs have feature parity, right? I planned to write our self-hosted Managed Agents worker in Ruby, and the agents rely on memory stores.**

Not for this feature. In a self-hosted sandbox, the worker is responsible for downloading and syncing a session's memory stores, and only three SDK workers do that: Python, TypeScript and Go.

The Ruby SDK doesn't mount stores, and neither do the C#, Java, PHP or Rust SDKs. Falling back to the `ant` CLI worker won't help, because it doesn't mount them either.

Write the process that serves memory-enabled sessions in one of the three supported languages, using `EnvironmentWorker` or its `handle_item()` / `handleItem()` / `HandleItem()` method. Self-hosted memory stores are also unavailable on Claude Platform on AWS and Claude Models on Google Cloud (Anthropic managed).